A finance manager likes the summaries her team gets from exported crypto reports, but she wants to see the full list of what is checked for each kind of report and does not know where it is written down.

For the tres-report-analyzer skill in the TRES Finance plugin for Claude Code, that list lives in `references/analysis-playbook.md`. The file holds the detailed analysis checklist for each TRES report type, and the skill tells Claude to read it during the analysis step.

The skill's main file, SKILL.md, gives only the general pattern for five groups: reconciliation, balance, transaction, cost basis and ERP reports. For ERP reports, for example, the pattern mentions missing account mappings and failed syncs. To see the detailed checklist for one particular report type, the manager opens the playbook file.